A materials lab screens battery-electrolyte candidates with an agent on Claude Mythos 5.1. Runs stretch over many simulation calls, and a researcher currently watches token totals by hand to decide when to ask for a summary. The lab is also deciding where to host the agent.

A task budget replaces the manual watching. The model receives a running countdown of tokens left in its agentic loop, set through `output_config.task_budget` on the Messages API with the beta header `task-budgets-2026-03-13`. The figure is advisory, not enforced.

Hosting narrows the options. For Claude Mythos 5.2, Claude Mythos 5.1 and Claude Mythos 5, task budgets (beta) are listed on the Claude API, Claude Models on Google Cloud (Anthropic managed or Google managed) and Microsoft Foundry (hosted on Anthropic). Claude Platform on AWS and Microsoft Foundry (hosted on Azure) list no Mythos model, so the lab crosses those two off.